The UI Toolkit runbook in the partner-built Zoom plugin for Claude, kept in the anthropics/knowledge-work-plugins repository, includes a step on framework constraints. There it advises validating the peer dependencies of the installed package, meaning the packages it expects the host project to supply. The runbook singles out one problem as common with the Zoom UI Toolkit: a React version mismatch.